Checking whether an invited colleague has joined yet means looking at the `status` of their organization invite. The Claude Admin API's listing includes accepted and expired invites alongside pending ones, and in the Python SDK it comes from `client.organization.invites.list()`. Should an invite need to be deleted, its ID from that listing is passed to `client.organization.invites.delete("invite_...")`.

```python
client = anthropic.Anthropic()

for invite in client.organization.invites.list(limit=10):
    if invite.email == "user@example.com":
        print(invite.id, invite.status)
```